**What the Claude Tag identity token says**

The identity token is the short-lived token that Claude presents to your OAuth 2.0 server in a Claude Tag authorization server connection. It names two things: your organization, and the agent making the request, where an agent is Claude's identity in one Slack channel. Your server reads the token and decides whether to issue an access token for it. Its design is based on the Workload Authorization Grant draft specification.